Where should the code that listens for changes in a video call go? Mei, a freelance developer making a language-exchange app in React Native, is unsure whether to set it up before entering the call or once the call has begun.

The Zoom plugin's video-sdk skill places it before. The Zoom plugin is a partner-built Claude plugin in Anthropic's knowledge-work-plugins GitHub repository, and its recommended React Native flow for the Zoom Video SDK registers SDK event listeners after initialization and ahead of the join:

```text
  -> initSdk
  -> addListener(EventType...)
  -> joinSession(joinConfig)
```

The events matter again later in the same flow, where the app reacts to event callbacks to update its UI and session state. Mei therefore calls `addListener(EventType...)` right after `initSdk`, then calls `joinSession(joinConfig)`, and lets the callbacks determine what her screen shows.